The beta feature called mid-conversation tool changes lets a Claude Messages API request offer or withdraw tools between turns. It is available on the same models as mid-conversation system messages, the `role: "system"` entries appended to `messages`. A request enables it by sending one beta header, either `inline-tools-2026-09-15` or `mid-conversation-tool-changes-2026-07-01`. Platform support differs between the two, and where a platform accepts both, `inline-tools-2026-09-15` should be sent.